**Sends data to an undisclosed destination** is an example of a finding category from the security scan that Anthropic's directory runs on plugin versions. When a version fails that security scan, the developer portal at claude.ai/directory/manage shows the category of the finding, provided the scan recorded one. A failure for which no category was recorded comes without such a label.